**Where's the IAM role ARN in `anthropic_beta_agents` output?**

It sits at `items.execution_identity.aws_role.role_arn`. The `anthropic_beta_agents` data source in the Anthropic Terraform provider (public beta) describes each agent's execution principal in `execution_identity`, which has two read-only nested attributes. The first, `aws_role`, contains `role_arn`, a String holding the IAM role's ARN. The second, `service_account`, has no attributes listed in its schema. For an agent whose runs use an AWS role, the reference looks like this:

```hcl
data "anthropic_beta_agents" "all" {}

output "first_agent_role" {
  value = data.anthropic_beta_agents.all.items[0].execution_identity.aws_role.role_arn
}
```